Omitting `display_name` from a Skills API request that creates a custom skill for Claude Managed Agents (beta) is allowed, and the skill then shows the value of the `name` field in its `SKILL.md` file. Supplying the field sets the display name explicitly, up to 255 characters, with no requirement that it be unique in the workspace. Java and PHP spell the field `displayName`, while C# and Go spell it `DisplayName`.